**Claude Code features that need a Claude subscription**

Cloud sessions, cloud scheduled tasks, Code Review, Remote Control, and the Chrome extension are Claude Code features that require a Claude subscription. This matters when an organization deploys Claude Code through Claude Console, Amazon Bedrock, Google Cloud's Agent Platform, or Microsoft Foundry. In those deployments, administrators should plan whether their developers also need Claude for Teams or Enterprise seats.